An async call, in the async tools feature of the Claude Messages API, is a tool call whose first result is a running result. The first result is the one in the `user` message right after the call, and a running result is a `tool_result` block with `status: "running"`. The call counts as running until its final result, which is any `tool_result` block other than a running one, is in `messages`. Async tools work on select models, for example Claude Fable 5.